A session in the Claude Managed Agents beta carries on after the server refuses a dangerous tool call. The refusal reaches the agent as a tool result flagged with `is_error` set to `true` and worded `Permission to use {tool_name} has been denied.` Unlike a paused call, which waits for your approval, this one cannot be overridden by your client. What produces it is the `auto` permission policy, when the server evaluates a call before execution and rates it high-risk.